`RateLimitException`, `NotFoundException` and `AnthropicServiceException` are typed exceptions in the Claude API Java SDK, meaning each is a named class that Java error-handling code can refer to. They are imported from `com.anthropic.errors`. These three are examples, not the full set, since the package contains other typed exceptions as well.

```java
import com.anthropic.errors.AnthropicServiceException;
import com.anthropic.errors.NotFoundException;
import com.anthropic.errors.RateLimitException;
```